With `anthropic-beta`, a raw HTTP request to the Claude API names the beta ID of the beta feature it uses. The header supplements `Content-Type`, `x-api-key` and `anthropic-version`, and all three stay on the request. One such ID is `server-side-fallback-2026-07-01`, for refusal fallbacks on Claude Fable 5.2, a beta feature that re-runs a declined request on a fallback model. Its `fallbacks` parameter is rejected by the Batches API and is unavailable on Amazon Bedrock, Vertex AI and Microsoft Foundry.

```bash
-H "Content-Type: application/json" \
-H "x-api-key: $ANTHROPIC_API_KEY" \
-H "anthropic-version: 2026-10-21" \
-H "anthropic-beta: server-side-fallback-2026-07-01" \
```